Two families in an advisor's book share a surname, and he worries that an answer about one could be mistaken for the other. Anthropic's Claude for Financial Advisors plugin addresses this in `ask-caisey.md`, its rules for questioning CAISey, the assistant of CAIS. An opening question about a household ends with a fixed sentence that the file calls the identity request, used word for word: "Please name the household you are answering about, and if more than one household matches, list them instead of answering." The sentence asks CAISey to state whom its figures concern and to list the candidates when several match. A follow-up question ends with a shorter form alone: "Please name the household you are answering about."